Tomás is writing his first desktop automation for a print shop and sees two ways to capture an image of the display. He wants to know how they differ so that he can implement each one correctly.

Both belong to the computer toolset in the Claude API beta Messages reference. The `screenshot` tool, with input type `BetaComputerScreenshotInput`, takes a screenshot of the screen, and its input lists no fields. The `zoom` tool, with input type `BetaComputerZoomInput`, captures only a specified rectangular region, given as four numbers (x0, y0, x1, y1) in `region`.

So a `tool_use` block with `name: "screenshot"` calls for an image of the screen, while one with `name: "zoom"` calls for the rectangle in its input, for example:

```json
{ "region": [0, 0, 500, 250] }
```

Those region numbers refer to the full-screenshot space.